**I get that List Users pages with cursors, but where do the cursor values come from, and which one goes where?**

Each response from the Claude API's List Users endpoint (`GET /v1/organizations/users`) hands you both cursors. The members are in an array named `data`, and two fields beside it mark its ends.

`last_id` is the last ID in `data`. Send it as the `after_id` query parameter to get the next page.

`first_id` is the first ID in `data`. Send it as the `before_id` query parameter to get the previous page.

So forward paging pairs `last_id` with `after_id`, and backward paging pairs `first_id` with `before_id`. Either field can be null, so check for that before putting it into a request.